Suppose a team wants to add Claude to a codebase and finds that its language is not covered by any official Anthropic SDK. The Claude API remains usable, because requests can be written by hand as plain HTTP calls carrying a JSON body. The same route serves anyone who specifically needs raw HTTP requests instead of a client library. In both situations the answer is raw HTTP, and cURL commands show the URL, headers and body that the team's own HTTP code has to reproduce.